`main.tf` is the Terraform file that defines a platform's buckets for Enterprise Frontier Safeguards (EFS, beta) on Claude models on Google Cloud (Google managed). Save it next to the `module` folder, with one `buckets` entry for each region you use. The value of `anthropic_org_id` is in the Claude Console's organization settings.

```hcl
module "anthropic_cms" {
  source           = "./module/cms-setup"
  project_id       = "BUCKET_PROJECT_ID"
  anthropic_org_id = "YOUR_ANTHROPIC_ORGANIZATION_ID"
  contents         = "records_transcripts_cases"

  buckets = {
    us = {
      name           = "YOUR_BUCKET_US"
      location       = "us-west3"
      endpoint_group = "us"
    }
  }
}

output "anthropic_enrollment" { value = module.anthropic_cms.enrollment }
```

These commands create the buckets:

```bash
gcloud auth application-default login
terraform init
terraform plan -out=efs.plan
terraform apply efs.plan
```